A consultant has finished setting up a client in TRES Finance and must tell her manager what was done and what remains open.

The `tres-onboarding` skill in the TRES Finance plugin for Claude Code ends with that kind of recap. Once all eight steps are done, or skipped where appropriate, the skill tells Claude to wrap up with a summary headed "Onboarding complete for [Entity Name]!" It covers:

- the number of wallets uploaded and the number of networks they span
- the collection of on-chain data
- balance validation, noting any outstanding issues
- gap reconciliation, noting its status
- the cost basis strategy that was configured
- the number of contacts exported and imported
- the number of rollup rules set up

The summary closes with the line "The entity is ready to go in TRES Finance."